A person who already has an account with a connector's product may choose to sign in with their Claude account, which is a beta option. To match that existing account, the developer needs the person's email address and checks it alongside the `email_verified` claim; the address appears in the ID token when the OAuth app requests the `email` scope. To get the person's name as well, the app requests the `profile` scope. The ID token includes a name only when the Claude account has one.